**Our Slack workspace ID looks like `T0123ABCD`. I'm guessing that's the kind of value I'll see in `sources.guest_policy.slack_workspace` on the Claude Tag resource in Terraform, right?**

It isn't. On the `anthropic_beta_claude_tag_slack_workspace` resource in the Anthropic Terraform provider, the `slack_workspace` entry contains one read-only string, `slack_workspace_id`, and that workspace identifier starts with `slws_`. The entry appears with that same single attribute under `sources.guest_policy`, `sources.instructions` and `sources.model`, so one full path is `sources.guest_policy.slack_workspace.slack_workspace_id`.

Slack's own workspace identifier, the one beginning with `T`, shows up in a different place in this resource's schema: the `workspace_id` attribute inside `slack_grid_channel.slack`.